**Date suffixes in model IDs on Google Cloud**

Only two IDs among the Opus, Sonnet and Haiku models end in a date: `claude-haiku-4-5-20251001` (Claude Haiku 4.5) and `claude-opus-4-5-20251101` (Claude Opus 4.5, deprecated). The others stop at the version number. For Haiku that is `claude-haiku-5-5`. Sonnet has `claude-sonnet-4-6`, `claude-sonnet-5`, `claude-sonnet-5-5` and `claude-sonnet-5-6`. Opus covers `claude-opus-4-6`, `claude-opus-4-7`, `claude-opus-4-8`, `claude-opus-5`, `claude-opus-5-5` and `claude-opus-5-6`. All thirteen are offered by Claude Models on Google Cloud (Anthropic managed).